An Amazon S3 bucket that is about to be reused as customer-owned storage for Enterprise Frontier Safeguards (EFS, in beta) on Claude Platform must first be emptied, down to earlier versions of its files. It may still hold Transcripts, Safety Cases and responses written by the team, all readable with access to the bucket and its key. Those files survive because deleting the storage destination leaves the bucket's contents untouched.